**Q: Someone said a Claude Managed Agents session keeps its progress if I get disconnected, and that one agent can run others. Both true?**

A: Both match what Anthropic lists for Claude Managed Agents, its suite of APIs for building and deploying agents. The first feature is long-running sessions: they operate autonomously for hours, and their progress and outputs persist even through disconnections. The second is multi-agent orchestration, in which agents can spin up and direct other agents to parallelize complex work. Anthropic named these two features, along with managed sandboxing and built-in governance, in the list of what Managed Agents includes in its September 28, 2026 post.